**What to put ahead of deployment in a tunnel runbook**

A runbook for rolling out the Claude Enterprise MCP tunnel stack needs one item placed before the deployment itself. That item can be written once, even if the runbook has one branch for Helm and another for Docker Compose, because the procedure is identical on both. The item is verifying the release that you are about to deploy.